A regional news aggregator pins every story to a map and wants one value back per article: the town where it happened. The developer asks how small the request setting can be.

With structured outputs, the Claude Messages API feature for schema-shaped responses, a single required string takes only this much, added to a request for a model such as `claude-opus-5-6`:

```json
{
  "output_config": {
    "format": {
      "type": "json_schema",
      "schema": {
        "type": "object",
        "properties": { "city": { "type": "string" } },
        "required": ["city"],
        "additionalProperties": false
      }
    }
  }
}
```

The schema describes an object whose one property, `city`, is a string, is mandatory, and has no extra properties beside it. Before placing a pin, the aggregator's code should confirm that `stop_reason` equals `end_turn` and then parse the last `text` block. A response that stopped for a different reason may carry partial JSON or none.